**Q: So our devices have Company Portal and the OS identity broker, and I'd love for the Entra sign-in to our managed MCP server to use that instead of a browser. I've looked all through the OAuth fields in the admin console and can't find the option. Where is it hiding?**

The option is the **Sign-in flow** field, and it is shown only after you enter **Tenant ID**. Set the Claude Desktop managed MCP server's **OAuth** menu to **Bring your own client**, then enter your Directory (tenant) ID in **Tenant ID**, which also requires **Scope**. **Sign-in flow** defaults to **System browser**. Change it to **OS identity broker (WAM / Company Portal)** when your devices have the OS identity broker.